Some teams federating Okta workloads to the Claude API want a rule keyed to something other than the Client ID in `sub`. Workload Identity Federation supports this as an optional step. In Okta, a claim is added to the access token from the authorization server's **Claims** tab. On the Anthropic side, the federation rule then checks that custom claim through either the `claims` map or a `condition` written in Common Expression Language (CEL).